Some portfolio problems do not appear among this month's deadlines. To catch them, Anthropic's claude-for-legal repository defines a wider check across six areas, namely unwatched assets, the expiration horizon, ownership hygiene, use in commerce (for trademarks only), registration gaps and deadline hygiene. The resulting report opens with this heading and finishes with recommended actions, highest priority first:

```
IP PORTFOLIO AUDIT — [date]
```

That health check is Mode 5 of the ip-legal plugin's portfolio skill, run as `/ip-legal:portfolio --audit`.